Front-end developer Aisha maintains an older-style plugin action that runs npm tasks, and she wants it limited to npm rather than the whole shell. The action is a legacy plugin command, a Markdown file in `commands/`, and its optional `allowed-tools` frontmatter field names the tools the command can use. The create-cowork-plugin skill in Anthropic's knowledge-work-plugins repository shows three patterns:

```yaml
# Specific tools
allowed-tools: Read, Write, Edit, Bash(git:*)

# Bash with specific commands only
allowed-tools: Bash(npm:*), Read

# MCP tools (specific)
allowed-tools: ["mcp__plugin_name_server__tool_name"]
```

The first pattern lists specific tools in a string. The second restricts Bash to specific commands, which is the one Aisha picks: `Bash(npm:*), Read`. The third names specific MCP tools in an array, for a command that should call a particular tool from an MCP server.